Four jobs are stuck in the retry queue of a podcast network's onboarding worker, each failing with a 400 while inviting a producer to the company's Claude Enterprise organization. Blind retries won't clear them, because `POST /v1/organizations/invites` on the Admin API returns 400 for conditions that repetition alone doesn't change:

- The email address already has a pending invite.
- The address already belongs to a member.
- The plan draws members from a finite seat pool, and no seat is free.

In the first two cases the error names the existing resource, so the worker can log it and close the job, since the person is already invited or already in. The third case needs action outside the worker: someone adds seats through the organization's plan management, and the request is then retried. Storing the error body with each failed job lets the developer tell these cases apart.